**`Read` deny rules across Claude Code versions**

A `Read` deny rule in Claude Code blocks both the Edit and Write tools on the paths it matches. Its reach was narrower in earlier releases. Before v2.1.228, the rule blocked the Edit tool only and didn't stop Write. Before v2.1.208, only an `Edit` deny rule blocked edits.